Thinking with tool use lets a Messages API agent reason between tool calls and keep that reasoning from turn to turn. It combines adaptive thinking, `thinking={"type": "adaptive"}`, with one tool call or several. The developer must return the thinking blocks, which hold the reasoning; they are required when tool results are sent. In Python, appending the whole response keeps them intact:

```python
messages.append({"role": "assistant", "content": first.content})
```

Here `first` is the earlier response from `client.messages.create`. A forced tool call skips thinking or returns an error.